**Route names in the log as evidence of an accepted credential**

An administrator checking a Claude Enterprise MCP tunnel wants two things from the tunnel client's log: evidence that Anthropic accepted the tunnel's connect token, and the expected route names. Both come from the same lines, those containing `relay authenticated`. Such a line shows acceptance of the connect token by Anthropic, and in a passing check the lines name your routes. The tunnel client is the part of the tunnel stack that writes this log.